Comparing a workspace's override with its organization's setting takes one call to the Claude API's beta List Workspace Rate Limits endpoint, because each limiter item carries the organization's figure beside the workspace's `value`. Code doing the comparison has to handle `null`, which is returned if the organization has configured no limit for that limiter type. The reference figure is in the field `org_limit`.